**Bootstrap keys that require user consent**

Consent-gated keys are Claude Desktop settings that can need the user's approval before the app applies them from a bootstrap server, the organization-hosted endpoint that returns configuration. They point at local commands and credential files, change where a user signs in, or change where requests are sent. Examples are `inferenceCredentialHelper` and its related keys, `inferenceVertexCredentialsFile`, the AWS profile keys, the inference base URL keys, and connector or marketplace entries that name a local command or helper. The prompt appears by default when `bootstrapUrl` came from a local configuration file or from user-scope registry policy.